**Q: I've been running agents in production for a while. Someone told me the Code with Claude session with Cognition, Gamma and Harvey was only about MCP. True?**

No, MCP was one topic among several. In the Code with Claude San Francisco session "Building AI-native: Inside the stacks powering Cognition, Gamma, and Harvey," the three teams discussed MCP (Model Context Protocol) in production, but they also covered multi-agent orchestration and the design of autonomous agents. The conversation further took in the tradeoffs that Cognition, Gamma and Harvey had each worked through while building their AI-native products. A recording is available from the session's page on claude.com.